**Release runbook: a C# product moving from Claude Opus 5.5 to Claude Opus 5.6**

This runbook covers a product with a Messages API backend in C#, an agent on Claude Managed Agents, and a Microsoft Foundry deployment. All three currently run Claude Opus 5.5 in fast mode.

1. **Decide on speed for each component.** Where Claude Opus 5.6 lacks fast mode, there are two options: use Claude Opus 5.5, or move to standard speed. The same choice applies to applications coming from Claude Opus 5. A Messages API request at standard speed has no `speed` field:

```json
{
  "model": "claude-opus-5-6",
  "max_tokens": 4096,
  "messages": [{ "role": "user", "content": "..." }]
}
```

2. **Update the managed agent.** In Claude Managed Agents, speed lives inside the agent's `model` object. In C#, remove `Speed` from `Model` to run at standard speed.

3. **Select the Foundry deployment.** On Microsoft Foundry, the deployment sets the speed, not the `speed` parameter. Use a `claude-opus-5-6` deployment for standard speed, or keep the `claude-opus-5-5-fast` deployment for fast mode.

4. **Rename rejected MCP servers in the backend.** If Claude Opus 5.6 rejects a server name used with the MCP connector, change it in both `McpServers` and `Tools`, the C# forms of `mcp_servers` and `tools`. That is sufficient for new conversations.

5. **Handle conversations already in progress.** These also need the new name in `ServerName` (`server_name` in the API) on every `mcp_tool_use` block that the backend sends back. The change edits earlier turns, so the failing blocks might have to be dropped.